"Captured content is temporarily unavailable. Try again shortly." is one of the 503 `overloaded_error` messages from the Compliance API local session endpoints. It reports that the transcript content of a local session, meaning a session that ran on a user's machine, cannot be returned right now. The condition is usually transient, though an unusable customer-managed encryption key can make it last. The first step is to retry with exponential backoff while keeping the `page` cursor unchanged, as the failed request returned nothing.